**I'm new to Claude plugins and saw one called Stats Compass in the marketplace. From the name I'm guessing it's for data work, but is it only for charts, or does it cover more than that?**

It covers more than charts. Stats Compass is a plugin listed in the Claude marketplace, and its listing describes it as "Multiple data science tools for data loading, cleaning, visualization, and ML workflows." Visualization is one of four areas it names. The other three are loading data, cleaning data, and ML workflows, where ML stands for machine learning. Your guess about data work is right: Stats Compass is a set of several data science tools rather than a single charting tool.